Right after an acquisition closes, legal's critical tasks are to update bank signatories by notifying the bank with closing documentation, confirm a bound D&O tail policy for the acquired entity's directors, execute IP assignments deferred from closing, and file a name change if the entity is being renamed. At high priority come transferring domain names and social media accounts, telling the registered agent about the ownership change, and notifying the Secretary of State where state law demands it. Together these form the Day 1 legal-owns list in integration-management, a corporate-legal plugin skill in Anthropic's claude-for-legal repository.